Lena, a DevOps lead, is reviewing a colleague's change to `gateway.yaml`. The change lets a developer who serves both the platform and data teams bill either one through Claude apps gateway on AWS. The new entry lists two model ids and nothing more, while the existing team entries carry several other settings.

She asks for one fix before merging. Claude apps gateway by default applies only the first policy under `managed.policies` that matches a developer, and the policy for a pair group such as `team-platform-and-data` is placed above the single-team ones. That makes it the policy the developer receives. Any other settings that the `team-platform` and `team-data` policies set should therefore be copied into the pair's policy, next to its `availableModels` list holding `platform-claude-opus-4-8` and `data-claude-opus-4-8` and its `enforceAvailableModels: true`.